When responses from a current Claude model contain more Markdown than you would like, look at how the prompt itself is written. A prompt formatted in Markdown might be shaping the reply, and removing that markup can reduce how much comes back. The general technique is to match the prompt's style to the output you want, since Claude's formatting may follow yours.